`org_security_control_attestation_updated`, a Security posture activity type in the Anthropic Compliance API, maps to the Entity Management class of the Open Cybersecurity Schema Framework (OCSF) 1.6.0. Set `class_uid` to `3004` and `category_uid` to `3` (Identity & Access Management). Entity Management events report an operation on a managed entity, which in this case is the organization's attestation for a security control.

```json
{
  "class_uid": 3004,
  "category_uid": 3
}
```